**Q: Our managed profile for Claude Desktop has nothing but app-behavior keys. Do the Enterprise Admin Console's settings still reach those devices?**

Yes. When a managed profile (a macOS configuration profile, a Windows registry policy, or the Linux `/etc/claude-desktop/managed-settings.json` file) sets only app-behavior keys, the console's settings apply on the device. The exception is the keys that Claude Desktop takes from the profile alone, which the console's values don't override.

The rules change as soon as the profile sets any other key, including `forceLoginOrgUUID`. With a key beyond app-behavior keys in the profile, the device uses the profile's configuration until its user moves the device to the admin console.